The issue tracker connector is the highest-leverage MCP connector for Claude Code, so wire it up first. MCP connectors link Claude Code to outside tools such as GitHub, Jira and Linear. You don't need to write the configuration yourself, because Claude writes it when you ask. Choose your tracker from the brackets in this prompt:

```
set up an MCP connector for [GitHub/Jira/Linear] in this repo
```